# What can change while a tool runner is running

The tool runner, in beta across the Python, TypeScript, C#, Go, Java, PHP and Ruby SDKs for the Claude API, repeats a cycle: it sends a request, runs the tools that Claude calls, and appends the results. The request isn't frozen during this cycle, though the permitted changes fall into groups with different conditions.

The output token limit can be raised or lowered mid-loop. Three further adjustments depend on the SDK: appending messages, retrying a turn, and editing a tool result before it has been sent for the first time. A history that has grown too long is shortened by compacting the conversation.

A second group requires a model that supports mid-conversation system messages and tool changes. Instructions change by addition: the developer takes over the message history, supplying messages in place of the runner's automatic handling, and appends a system message after that turn's tool results. Tools change through two helpers:

| SDK | Add | Remove |
|---|---|---|
| Python, Ruby | `add_tools()` | `remove_tools()` |
| TypeScript, PHP | `addTools()` | `removeTools()` |
| Java | `addTool()` | `removeTool()` |
| C#, Go | `AddTools()` | `RemoveTools()` |

Either helper works only on a runner created with the `inline-tools-2026-09-15` beta, and the platform has to accept that beta.

What counts as a takeover varies by language. In Ruby it depends on where the code runs. Assigning a new value to `runner.params[:messages]` takes over the history from within an `each_message` or `each_streaming` block, and not from anywhere else.